**We're porting a service from the Claude API to Claude Platform on AWS. Since it's AWS, I add the `anthropic.` prefix to the Claude Fable 5.1 ID, correct?**

No, leave the ID alone. Claude Platform on AWS identifies Claude Fable 5.1 as `claude-fable-5-1`, exactly as the Claude API does. The prefixed forms are for Amazon Bedrock, which is listed as a separate platform.

In total, five platforms use the bare `claude-fable-5-1`:

- Claude API
- Claude Platform on AWS
- Microsoft Foundry
- Claude Models on Google Cloud (Google managed)
- Claude Models on Google Cloud (Anthropic managed)

Moving between any of these five requires no change to the model string for Claude Fable 5.1.